The restart sequence after redeploying an old release of self-hosted Claude Managed Agents has three stages:

1. Restart any port-forward, along with any workers that you stopped.
2. Start a session and ask the agent to run a command.
3. Start your clients again, provided that the command ran.

A failure in this check, or in any earlier step of the rollback, means that you troubleshoot the deployment.